# Review Checklist for a Rendered Strip Profile Slide

This checklist applies to slides made under the fsi-strip-profile skill, which the investment-banking plugin in Anthropic's anthropics/financial-services repository uses to create strip profiles (information-dense company slides for pitch books). The slides are built with PptxGenJS.

**Bounds**

- Confirm that every element lies on the slide. PptxGenJS coordinates are in inches, with x going from 0 at the left edge to 10 at the right and y going from 0 at the top to 7.5 at the bottom of a 4:3 slide.
- Confirm that content respects the 0.3-inch margin that the skill asks for on all sides.

**Type sizes**

The skill lists exact values to use:

| Element | Size |
|---|---|
| Slide title | 24pt, bold, company brand color |
| Quadrant header | 14pt, bold |
| Body and bullets | 11pt, regular weight |
| Table text | 10pt, or 9pt for dense tables |
| Chart labels | 9pt, kept short |
| Source or footer line | 8pt, at the bottom of the slide |

- Look for overflowing text. The skill flags the remedy as critical: reduce the font by 1pt and re-render.

**Visual elements**

- Check that a thin horizontal divider separates the upper quadrants from the lower quadrants.
- Check the top-right corner for the company logo, which belongs there if one is available.
- Check that table gridlines are subtle and light gray, using the color #CCCCCC.